**Which platform clients are still beta, and do they need extra config?**

*Doing a review before we standardize on the Anthropic Python SDK across clouds. Anything pre-GA I should flag?*

Flag two of the six platform clients. `AnthropicAWS`, for Claude Platform on AWS, and `AnthropicGoogleCloud`, for Claude Models on Google Cloud (Anthropic managed), are both in beta. Each one takes a workspace ID, which you supply in code or through the environment.

In code, use the `workspace_id` constructor argument:

```python
from anthropic import AnthropicAWS

client = AnthropicAWS(workspace_id="your-workspace-id")
```

For the environment route, the variable name depends on the client:

* `AnthropicAWS` reads `ANTHROPIC_AWS_WORKSPACE_ID`.
* `AnthropicGoogleCloud` reads `ANTHROPIC_GOOGLE_CLOUD_WORKSPACE_ID`.

Their dependencies come from `pip install "anthropic[aws]"` and `pip install "anthropic[google_cloud]"` respectively.